**Why a scripted Claude Code run gets its web fetch denied**

A WebFetch request that goes through in a terminal session may be denied when Claude Code runs through the Agent SDK or the `claude -p` command. Terminal and VS Code sessions begin in auto mode by default, while these runs don't, and any call there that requires approval gets refused. Approve the domain with an allow rule like `WebFetch(domain:example.com)`, or launch the run in auto mode. The permission mode these runs begin in is Manual mode.